**Q: I hid captions in my Zoom Meeting SDK app, but the transcript still shows up. Why can't I make it go away from my side?**

Your UI may not be the layer that controls it. The Zoom plugin's Meeting SDK forum-questions reference, in Anthropic's knowledge-work-plugins repository, lists this as a common question along with how to enable captions. Its approach to both is to separate "what the host/account policy controls" from "what SDK UI controls". The constraint it calls out is that some transcript and caption behaviors are server-side policy and are not fully suppressible from the SDK UI alone. Work out which of the two layers governs the transcript behavior you're seeing before changing more client code.